A moving company's ops tool downloads the whole launch history of its hourly dispatch-summary agent, then throws away everything that succeeded. The developer only cares about the failures.

In Claude Managed Agents (beta), each trigger attempt of a scheduled deployment writes a deployment run record, and the `has_error` filter narrows the listing to failed runs. In the Python SDK:

```python
for run in client.beta.deployment_runs.list(deployment_id=deployment.id, has_error=True):
    print(run.created_at, run.error.type, run.error.message)
```

The TypeScript SDK spells the resource `deploymentRuns` and iterates with `for await`:

```typescript
for await (const run of client.beta.deploymentRuns.list({
  deployment_id: deployment.id,
  has_error: true,
})) {
  console.log(run.created_at, run.error?.type, run.error?.message);
}
```

Over raw HTTP the request is `GET /v1/deployment_runs?deployment_id=...&has_error=true`, sent with the beta header `managed-agents-2026-04-01`, which the SDK adds automatically. Every returned run has an `error` whose `type` explains why session creation was rejected.